Combining `doc1.pdf`, `doc2.pdf` and `doc3.pdf` into `merged.pdf` takes two nested loops in Python: the outer one opens each file, and the inner one copies its pages into one shared writer. The output file is opened in `"wb"` mode for saving. This is the pypdf merge recipe, built on `PdfReader` and `PdfWriter`, from the `pdf` skill in the research-agent demo of anthropics/claude-agent-sdk-demos.

```python
from pypdf import PdfWriter, PdfReader

writer = PdfWriter()
for pdf_file in ["doc1.pdf", "doc2.pdf", "doc3.pdf"]:
    reader = PdfReader(pdf_file)
    for page in reader.pages:
        writer.add_page(page)

with open("merged.pdf", "wb") as output:
    writer.write(output)
```